`crc:read:admin` is a classic Zoom OAuth scope in the Conference Room Connector (CRC) group. Its description reads "View and manage CRC configuration", and it has a single associated API, Get participant identifier code. The scope is listed in the classic OAuth scopes reference inside the oauth skill of the Zoom plugin, found at `partner-built/zoom-plugin` in the GitHub repository anthropics/knowledge-work-plugins. That reference is sourced from developers.zoom.us/docs/integrations/oauth-scopes/.